**Fields in the Revoke API Key example response**

Revoke API Key (`POST /v1/organizations/api_keys/{api_key_id}/revoke`) is the Claude API's beta endpoint for turning a key off permanently. Its example 200 response is an API key object with eleven top-level fields: `id`, `created_at`, `created_by`, `expires_at`, `key_type`, `name`, `partial_key_hint`, `principal`, `scope`, `status` and `type`. The `type` field is set to `"api_key"`. An excerpt:

```json
{
  "id": "apikey_01BcDeFgHjKmNpQrStUvWxYz",
  "name": "Developer Key",
  "type": "api_key"
}
```